**Subscribe form in the MCP Inspector's Events tab**

The subscribe form on the Events tab of the MCP Inspector web client sets up a subscription to one event type. It shows the type's input and payload schemas, the headers its requests carry and a form for arguments. A picker chooses the delivery mode among poll, push and webhook, restricted to the modes that type supports, and the chosen mode's options appear with it. If the form's contents match a subscription already running, the **Subscribe** button turns into **Unsubscribe**. The tab requires a modern-era connection to a server declaring `io.modelcontextprotocol/events`.